**Q: I've got a lot of message batches and want all of them in one array. Do I need to write my own loop to fetch page after page with the Anthropic TypeScript SDK?**

No. List methods in the Claude API are paginated, meaning results come back one page at a time, but the TypeScript SDK can handle the paging for you. Iterate over the list call with `for await ... of`, and the SDK requests further pages automatically as they are needed:

```typescript
async function fetchAllMessageBatches() {
  const allMessageBatches = [];
  // Automatically fetches more pages as needed.
  for await (const messageBatch of client.messages.batches.list({ limit: 20 })) {
    allMessageBatches.push(messageBatch);
  }
  return allMessageBatches;
}
```

Each pass through the loop gives you one message batch, and the loop runs through the items across all pages, not only the first.